The official Pipedrive connector for Claude is, according to its marketplace listing, built and maintained by Pipedrive itself. The listing states that it uses secure OAuth authentication and that it gives Claude access to live data in the Pipedrive CRM (customer relationship management system). That access respects the permissions the user already has in Pipedrive.